A Claude Tag Bundle, the named set of access that Claude uses in a Slack channel or workspace, can be managed in two places. Creating and editing a Bundle work both in claude.ai and through the Claude API's beta organization API. Two actions are the exception: changing the Bundle's connectors and deleting the Bundle are possible only in claude.ai.